TinyFish, the Claude marketplace plugin for browser automation and web scraping, offers a route for direct control of a browser in addition to its web agent. It can open a headless cloud browser session with CDP access. That access is provided for Playwright, Puppeteer, or Selenium, the three tools its listing names.